**Choosing an entry point for custom tools, hooks or interactive sessions**

A Python application may need a two-way, interactive conversation with Claude Code, its own functions offered to Claude as tools, or hooks, meaning functions the Claude Code application calls at set points in the agent loop. The Claude Agent SDK for Python has two entry points, and these needs lead to `ClaudeSDKClient`. Custom tools and hooks written as Python functions are what it adds over the other entry point, the async function `query()`.